# Design note: recording agents from Managed Agents on Amazon Bedrock in an inventory

An internal inventory keeps one row for each agent created through the beta call `POST /anthropic/v1/agents`. This note picks the response fields that the row stores.

**Keys.** The response is an object with `type: "agent"` and an `id` beginning with `agent_`, which serves as the primary key. The row also stores `resource_arn`. That ARN names the agent itself and not an IAM role, and it never changes. The column is nullable, since an agent created without one returns null.

**Creation data.** `created_at` is the time version 1 was created, and `created_by` identifies the caller that created the agent. Both are identical on every version, so they are written once. `created_by` is null when no creator was recorded. Otherwise its fields depend on `type`:

| `type` | Caller | Fields |
|---|---|---|
| `person_actor` | Person signed in through an identity provider | `issuer`, `subject` |
| `role_actor` | IAM role | `arn`, `role_id` |
| `iam_user_actor` | IAM user | `arn`, `iam_user_id` |
| `root_user_actor` | Root user of an AWS account | `arn` |

For an `iam_user_actor`, the inventory matches on `iam_user_id`. The `arn` shows the user's ARN as it was at the time of the request, and a rename gives the user a new ARN while the ID stays the same.

**Nullable state.** `archived_at` is null for an agent that is not archived, so the inventory treats null as active. `description` and `system` (the system prompt) stay null until someone sets them, and their columns allow null as well.